Managed Agents vaults, which hold an end user's credentials for third-party services, are offered on three platforms. These are the Claude API, Claude Platform on AWS, and Claude Models on Google Cloud (Anthropic managed). On each of them vaults are reached through the Managed Agents API, and on each of them the status is beta.